To save typing, a gym chain's deploy script sends Helm only the lines that changed and tells it to carry over the rest from last time. After the chain closed its personal-training booking server, the route to that server was still configured.

The script upgrades the Anthropic Helm chart for Claude Platform MCP tunnels (research preview) with `--reuse-values`. Helm deep-merges values, and that merge can silently fail to remove a deleted route, which is a key under `gateway.config.routes` that maps to an upstream MCP server. No error signals the leftover.

The fix is to maintain one complete `values.yaml` listing only the routes that should exist, drop `--reuse-values`, and pass the whole file with a pinned chart version:

```bash
helm upgrade mcp-tunnel \
  oci://us-docker.pkg.dev/anthropic-public-registry/charts/mcp-tunnel \
  --version 2.1.0 \
  -n mcp-tunnel \
  -f values.yaml
```